Claude Code 0.2.54 was an early release of Claude Code, Anthropic's agentic coding tool that runs in the terminal. It made three changes. Starting a message with '#' became a quick way to add to Memory. Pressing ctrl+r displayed the full output of long tool results. The release also added support for the MCP SSE transport, and a later version, 0.2.106, allowed MCP SSE server configs to specify custom headers.